**Backward compatibility of MCP Server Cards**

MCP Server Cards, the pre-connection metadata documents for remote Model Context Protocol (MCP) servers, are optional and fully backward compatible under SEP-2127 (created 2026-01-21, Final, preserved as a historical record). Servers that publish no card continue to work through standard MCP connections and runtime discovery. Clients that lack card support can ignore cards and connect using configured endpoints. The extension requires no changes to core MCP protocol messages or connection flows.